**Our deploy script restarts workers with `kill -9` because it's quick. The worker flushes everything on exit anyway, right?**

It doesn't. `kill -9` sends SIGKILL, and a killed self-hosted worker for Managed Agents (beta) runs no teardown, so memory edits that had not yet synced to the memory store are lost. A clean stop takes two steps. First, confirm that SIGTERM and SIGINT cancel the worker; the `ant` CLI does this itself, while an SDK worker needs you to wire it up. Second, have the deploy script send SIGTERM and wait before resorting to a hard kill. The worker uses that time to end any in-flight tool call and to upload changed files to the memory store.